`anthropic.Base64PDFSourceParam` is the document source type in the Anthropic Go SDK that carries a PDF's content inline in a Claude API message. Its `Data` field takes the file as a base64 string, produced from the raw bytes with `base64.StdEncoding.EncodeToString`. Wrap the source in `anthropic.NewDocumentBlock` and follow it with a text block that holds the instruction:

```go
b64 := base64.StdEncoding.EncodeToString(pdfBytes)

msg := anthropic.NewUserMessage(
    anthropic.NewDocumentBlock(anthropic.Base64PDFSourceParam{Data: b64}),
    anthropic.NewTextBlock("Summarize this document"),
)
```